**How to Handle Version-Sensitive APIs in a Zoom React Native Video SDK App**

"Deprecated and Contradictions" is a troubleshooting page for the React Native Video SDK inside the partner-built Zoom plugin, found in the anthropics/knowledge-work-plugins repository. It records six inconsistencies and risks, drawn by its own account from crawled docs/reference pages and analysis of the local package, and gives an action for each. The steps below apply the three items that turn on which version of the SDK wrapper is in use.

1. **Pin versions.** The page describes a large risk of API surface drift: many helpers, enums and types in the React Native reference evolve from release to release. Pinning is its first recommended action against that risk.

2. **Put adapters around helper and event APIs.** Alongside pinning, the page recommends keeping app-level adapter boundaries, which are layers of the app's own code placed between the rest of the app and these SDK APIs.

3. **Match field names to the installed types.** Sample code and docs sometimes show `username`, whereas current typed wrappers often use `userName`. Open the type definitions of the installed wrapper version and normalize the app's code to exactly what they declare, rather than copying a sample's spelling.

4. **Confirm annotation support before building on it.** The page reports deprecation signals on the annotation helper type and class pages of the crawled reference. It says to regard annotation helper APIs as version-sensitive and to verify current support ahead of adopting them for any new feature.